A line such as "Outlining the bulk copy and change capture step." can reach the client while Claude is still thinking, telling the user which part of the task is in progress. These brief status lines are thinking titles, a beta feature of the Claude Messages API. A streamed request asks for them with `thinking.display` set to `"titles"`. Because of the beta status, the header `thinking-display-titles-2026-12-01` belongs on each such request, and leaving it off makes the API answer with a 400 error.